The canva-creator skill in Anthropic's small-business plugin paces its Canva calls by calendar row. Within one row it fires the candidate designs in parallel, and the exports in parallel too, but it never parallelizes multiple rows. A 30-second pause separates rows, which caps a burst at 3 generations plus 3 exports per ~30 seconds, well under Canva's limit of 100 requests per minute. Job status is polled every 3-5 seconds and no faster, since the skill says tighter intervals burn quota without speeding up completion.